**Q: The Server Card has no capabilities field, so I figured I'd just list my server's capabilities and supported extensions under `_meta`. Fine?**

That is not what `_meta` is for. In an MCP Server Card, the static description of a remote Model Context Protocol server defined by SEP-2127 (Final, created 2026-01-21), the optional namespaced `_meta` data carries non-standard metadata. It is not used to advertise MCP capabilities or negotiated extension support, and it is not a substitute for standardized capability or extension fields.

Clients learn capabilities and extensions through live protocol negotiation after they connect. An example of an appropriate use of namespaced `_meta` is a vendor attaching installation hints directly to its card.